Two editors share a newsroom publishing assistant built on Claude Managed Agents. When the agent wants to publish a story, the TypeScript client shows an editor a yes-or-no dialog. Sometimes the night editor approves from another console first, and the original dialog stays on screen asking a question that is already settled.

The Managed Agents reference custom tool loop, Anthropic's TypeScript example for tools that the client runs, covers this case. It takes the first processed `user.tool_confirmation` for a call as the decision, no matter who sent it, and a confirmation with `result: "allow"` ends any approval prompt still open for that call. The prompt lives in `approvedByUser(name, input, signal)`, a function the developer writes. Its third argument is an `AbortSignal`, and the function should stop when that signal aborts, which here means closing the dialog. The loop needs `@anthropic-ai/sdk` 1.19.0 or later.